# Handoff letter: taking over the calendar assistant on Claude Managed Agents

Tomás,

You inherit a small integration, so here is the order in which its parts depend on each other.

Everything hangs from the agent. We created it with `POST /v1/agents`, where `model`, `system`, `tools`, `mcp_servers` and `skills` are top-level fields. A session cannot start without the ID of an agent that already exists, so if you rebuild this from scratch, the agent comes before anything that runs.

You will notice that the calendar entry in `mcp_servers` has no token. That is correct. Each entry declares `{type, name, url}` and nothing about auth. The secret lives in a vault, a separate resource that stores credentials. We add credentials with the Python SDK call `client.beta.vaults.credentials.create`, and each session receives the vault through `vault_ids`. The calendar uses OAuth, and Anthropic refreshes the token automatically from the stored refresh token, which is why you will find no refresh job. Vaults can also hold credentials for services that are not MCP servers, should you add one.

My one painful lesson came when I asked the assistant to draft an agenda from a spreadsheet that was never mounted. The request was perfectly clear. The session still found the gap partway through, flailed, and gave up. A missing tool, credential or piece of context ends the same way. Before you create a session for a new kind of task, confirm three things:

1. Every action in the task maps to a configured tool or MCP server.
2. Every MCP server has a vault credential.
3. Every file or host the task mentions is mounted or reachable.

Good luck,
Ines